Picking the branch that a Claude Managed Agents session works from takes a small nested dict, `{"type": "branch", "name": "main"}`, supplied as `checkout`. The credential for GitHub is read from the process environment in Python with `os.environ["GITHUB_TOKEN"]` and passed as `authorization_token`. A location such as `/workspace/repo` goes in `mount_path`, and the repository address goes in `url`. All four are fields of the `github_repository` resource given to `client.beta.sessions.create` in `resources`.